**We use Claude Haiku to save money and Claude Opus for hard cases. Where might one Skill fall short on each?** *Chatty question, sorry, but I don't want to test blindly!*

The two models call for opposite checks. With Claude Haiku, the fast and economical model, ask whether the Agent Skill provides enough guidance. Instructions that work perfectly for Opus might need more detail for Haiku.

With Claude Opus, the model with powerful reasoning, ask whether the Skill avoids over-explaining.

In practice, you look for too little direction on Haiku and too much on Opus. A Skill is an addition to the underlying model, so run yours on both and aim for instructions in `SKILL.md` that work well with each of them.